**Decision guide: separating untrusted workloads in self-hosted Managed Agents**

In Claude Managed Agents (beta), a self-hosted sandbox is served by a worker, the process you run to claim work items. The right unit of separation for untrusted workloads depends on how that worker authenticates.

**If the worker uses the environment service key.** `ANTHROPIC_ENVIRONMENT_KEY` is scoped to a single environment's work queue. Consider a separate workspace and environment for each trust boundary, so that each key reaches only that boundary's sessions.

**If you reach Managed Agents through a cloud platform.** The platform's own credentials take the place of the environment service key for worker authentication. Those credentials are what you have to protect. On all cloud platforms, place tool calls somewhere with no path to the worker's cloud credentials and no path to the cloud metadata server.

**If the platform is Claude Models on Google Cloud (Anthropic managed).** Choose the Google Cloud project as the dividing line. The IAM role that the worker holds covers all workspaces in its project, so splitting workloads into several workspaces within one project leaves the worker's reach unchanged. Give each untrusted workload a project of its own.

| Situation | Worker credential | Separate by |
|---|---|---|
| Environment service key in use | `ANTHROPIC_ENVIRONMENT_KEY` | Workspace and environment |
| Claude Models on Google Cloud (Anthropic managed) | Platform credentials, with a project-wide IAM role | Google Cloud project |